**The "Background command is still running" message in Claude Code**

```text
Background command "<description>" is still running
```

This Claude Code message means Claude is checking on a background command that stopped producing output while you were away from the terminal. Every check-in reads the full context, so it adds to usage. Check-ins on a subagent's commands happen without showing the message. Stopping the command from `/tasks` ends the check-ins. When you can see the message, replying to Claude also ends them and leaves the command running.